Even a list call with no resource ID in its path can return 404 from the Claude Compliance API. That happens when the request failed to authenticate or when the path does not exist, so check the key in the `x-api-key` header and the URL. Both situations produce a message of just two words:

```text
Not found
```

Do not read it as an authentication failure when it comes from the Security posture endpoint, where the bare message points to something else.